`IMeetingUIController` is a Windows-only Zoom Meeting SDK controller for SDK UI window control and toolbar customization, obtained with `GetUIController()`. The Zoom plugin's singleton hierarchy guide lists three more Windows-only controllers for the interface and shared content. `IAnnotationController` (`GetAnnotationController()`) handles drawing and annotation on shared content, `IMeetingRemoteController` (`GetMeetingRemoteController()`) handles remote control of shared content, and `IMeetingIndicatorController` (`GetMeetingIndicatorController()`) handles UI indicators and status.